**Expanding deadlines more than 14 days out**

To see the details of clinic deadlines more than 14 days away, a user adds a horizon flag, because by default that group is reduced to a count:

```
/deadlines --report --horizon=30
```

Nearer deadlines are listed individually under headings for the 8-14 day window, the 4-7 day window, and today through the next 3 days. Above all of these sits the overdue table, which is marked for immediate attention and states the days overdue. This ordering by urgency is the report template of the `/deadlines` skill in the legal-clinic plugin, in the GitHub repository anthropics/claude-for-legal.